**Q: I have hundreds of documents to review, far too many for one conversation. Can a Claude agent split that up by itself, and how mature is that capability?**

It can, with dynamic workflows in Claude Managed Agents. The agent writes a workflow, which is a program that runs many agents, collects what each returns and combines the results. A review of hundreds of documents is the kind of task this suits.

On maturity, the feature is in beta, and your choice of model doesn't alter that. An agent on `claude-opus-5-6` and an agent on `claude-haiku-4-5-20251001` both get dynamic workflows with beta status, as does every other model. Using the feature requires the `managed-agents-2026-04-01` beta header.